**Where Claude's knowledge comes from**

Claude, Anthropic's AI model, has two stores of knowledge about the world. Parametric memory is whatever was baked into the model during training. Context is everything present in the current conversation. Anything Claude knows belongs to one or the other. In a chat, an answer can draw on three inputs: knowledge from training, material the user put into the conversation, and information the model looks up on its own. The second and third inputs both reach Claude as context.